**Starting clean, and duplicate prompts in one wave**

To make Anthropic's orchestration-mode example (Claude API, Python SDK) recompute its subagent results from scratch, remove the JSON file in which they were saved. That file lets one run skip prompts that a previous run already finished. It offers no such protection among prompts in the same parallel batch, or wave, so identical subtasks queued together are not deduplicated by it. The file is the result journal, located at the path held in `JOURNAL_PATH`.